Validating an AWS S3 bucket name with a regular expression, writing a JSON configuration for an AWS Lambda function, and extracting the AWS region from an ARN with a Python function are three tasks for testing an AWS coding prompt. Together they cover the prompt's three output formats: regex, JSON and Python. They are the sample test cases generated with Claude in the lesson on generating test datasets in Claude Academy's "Claude with Google Cloud's Vertex AI" course.